# How to page through a Claude Tag API list by hand

These steps apply to raw HTTP callers such as cURL. The Claude Tag API, which manages Claude Tag in Slack, is a beta for Claude Enterprise organizations, and each cURL request carries `x-api-key`, `anthropic-version: 2026-10-21` and `anthropic-beta: experimental-claude-tag-2026-10-21`.

1. **Pick a page size.** Set `limit` to a number from 1 to 100, or omit it to get 20 items per page. Every list rejects a value outside that range with `400`.
2. **Send the first request and read `next_page`.** This JSON field holds the cursor, a value that the response includes while further pages remain.
3. **Send the cursor back as `page`.** Copy it exactly. Cursors aren't meant to be parsed, edited or built by your code.
4. **Leave the other query parameters alone.** One of them, `include_inherited`, chooses between stored and inherited values, and switching it partway through the list returns `400`.
5. **Stop only on `"next_page": null`.** The item count tells you nothing about the end. A page of Slack channels may come back with fewer channels than `limit`, or with zero, while still carrying a cursor.

Items arrive newest first according to `created_at`. That ordering holds for all lists in the Claude Tag API and can't be changed, so a report that needs the oldest channels at the top has to collect the pages and sort them itself.